**Making sure the proxy notices replaced files on Docker Compose**

Whether the proxy of a Claude Enterprise MCP tunnel notices your new server certificate on Docker Compose depends on the tool that replaced the files. After `mv` or `install`, it doesn't see the change. Copying over the existing files is the method that works, so go to the install's deployment directory and use `cp`, pointing `/path/to` at wherever the new `tls.key` and `tls.crt` are stored:

```bash
sudo cp /path/to/tls.key data/tls.key && sudo cp /path/to/tls.crt data/tls.crt
```